An IT lead at a machining plant is asked to approve the morning Operations page. Before she signs, she wants to know which piece of code does the math and what it depends on.

In Anthropic's Claude for Manufacturing plugin, the morning-plant-pulse skill puts all of its arithmetic in one compute engine, `scripts/pulse_compute.py`. It is written in standard-library Python and runs once per pulse, meaning once for each morning report. The engine reads the plant's export folder, which may hold CSV files or XLSX workbooks with one table per sheet, and it recognises each file by its header. It computes every figure that the Operations page prints. The page code only selects and formats those figures and does no arithmetic, so her review of the calculations comes down to that one script.